**`examples/gateway/gcp`: reference assets for Claude apps gateway on Google Cloud**

The directory `examples/gateway/gcp` in the `anthropics/claude-code` GitHub repository holds reference assets that automate deploying Claude apps gateway on Cloud Run. It contains:

* `setup.sh`, an idempotent `gcloud` provisioner covering everything from enabling APIs through the first deploy
* `terraform/`, the same deployment written as infrastructure-as-code
* `gateway.yaml.example` and a `Dockerfile` for the distroless runtime image, both usable on Cloud Run and on GKE

These files are working examples and not a supported production artifact, so review them and adapt them to your environment.